Priya runs platform engineering at a logistics company and keeps a hand-edited spreadsheet of which automation accounts can reach each Claude workspace. It drifts out of date within weeks, and she wants to ask the system directly instead.

The Claude API answers this with its List Service Account Workspace Members endpoint, which lists the service accounts that are members of one workspace:

```
GET /v1/organizations/workspaces/{workspace_id}/service_accounts
```

The path parameter `workspace_id` is a string holding the ID of the workspace, so Priya makes one call for each workspace she wants to check. The request needs an OAuth access token with the `org:admin` scope; Admin API keys are not accepted. Her spreadsheet replacement should allow for three gaps: an archived workspace returns 400, the implicit default-workspace membership is not listed, and memberships of archived service accounts are omitted.